Starting points are within the scope of Claude's help, while final work product and authoritative citations are outside it. Law clinic students using the legal-clinic plugin in Anthropic's claude-for-legal repository are given this one yes and two noes in printed form. They appear on the one-page student reference card, which the plugin's onboarding skill produces when run as `/ramp --card`.